At the end of a pilot, Amara, an administrator at a design studio, wanted to strip every add-on from a Claude Tag setup. She sent a request with the body `{}`, checked afterwards, and found everything still in place.

The beta Update Bundle Plugins endpoint of the Claude API (`POST /v1/organizations/claude_tag/bundles/{bundle_id}/plugins`) sets the Plugins a Bundle holds through `plugin_ids`, an optional array of strings or null. Leaving the field out changes nothing, which explains her result. To clear the list, she sends either of these bodies:

```json
{"plugin_ids": []}
```

```json
{"plugin_ids": null}
```

An array with entries replaces the Bundle's whole list; it is not merged with what was there. Sending `{"plugin_ids": ["plugin_01JyHfbRkZvD1gW7oTqXc3Ne"]}` leaves the Bundle holding that single Plugin.